**I generated an environment key in the Claude Console for my self-hosted Managed Agents worker. That's all it needs for Claude Platform on AWS, right?**

No, that key won't work. The Claude Platform on AWS endpoint doesn't accept environment keys generated in the Claude Console. For Claude Managed Agents on Claude Platform on AWS, a worker on a self-hosted environment has two ways to authenticate: AWS IAM with SigV4 request signing, or an API key that you generate in the AWS Console.

Pay attention to which console issues the credential, because the API key option means a key from the AWS Console. Worker authentication is one of three areas where Claude Platform on AWS departs from first-party Claude Managed Agents, so switch credentials when you move a worker over.